A junior admin tests several web servers for the Claude Desktop older-servers change (Claude for Government or third-party, 3P). One prints nothing and another prints two lines, and he isn't sure which result counts. He ran this with OpenSSL 3 or later:

```bash
openssl s_client -connect git.example.com:443 \
  -cipher ECDHE+AESGCM -groups P-256:P-384:P-521 \
  </dev/null 2>&1 | grep -E 'Cipher is|sigalg'
```

The first matching result applies, in this order: no output; `Cipher is (NONE)`; a `sigalg` value starting with `dsa` or `DSA`; then `Cipher is` followed by a cipher name, which means the server needs no change. A cipher name therefore doesn't clear a server that also shows a DSA `sigalg`. No output means the check didn't run or didn't reach the server, so he reruns it without the `| grep` part to see the error.